**I heard that most uploads on Scribd and Slideshare were poorly described before Claude came in. Was it really the majority?**

Yes. Scribd, Inc. found that approximately 70% of the user-uploaded content on Scribd and Slideshare had metadata that was either low in quality or missing altogether. Metadata is the descriptive information attached to an upload, such as its title, description or category, and the gap was primarily in descriptions. The practical effect was that users had difficulty discovering relevant material. According to Anthropic's case study on the company, metadata generated by Claude helped address that 70% of content.